The Claude Enterprise plan includes everything in the Team plan and adds advanced security, data and user management. Its additions are Claude Security for managed vulnerability scanning (beta), group spend limits, role-based permissions, SCIM, audit logs, the Compliance API, custom data retention controls, network-level access control and IP allowlisting. Since Claude Code is part of the Team plan, it is part of Enterprise as well.